A man who runs both a bike repair shop and a rental stand wants callers to hear something different at each: a separate line, a separate voice, and a separate hello.

AgentPhone, a connector in the Claude marketplace, lets users create agents that each have their own number, voice, greeting and behavior. He can therefore set up one agent for repairs and another for rentals. The listed tools for this include:

```
create_agent
get_agent
list_agents
delete_agent
list_voices
```

He could browse the options with `list_voices`, make each agent with `create_agent`, review them with `list_agents` or `get_agent`, and remove the rental agent with `delete_agent` if he closes the stand.